# How to close a Zoom RTMS stream on purpose

RTMS is Zoom's WebSocket protocol for delivering audio, video, screen share, transcript and chat data to a backend. A session uses a signaling socket for control messages and one or more media sockets for data. The RTMS connection reference in the Zoom plugin (`partner-built/zoom-plugin` in Anthropic's knowledge-work-plugins repository) describes a way for the backend to end a stream cleanly.

**1. Decide whether you need it.** Without a close request, an app learns that a stream has ended from a stop webhook or from a socket failure. The plugin's reference recommends graceful closure when the app wants deterministic teardown instead of waiting for either of those.

**2. Confirm the message number.** The example uses 21 for `STREAM_CLOSE_REQ`. The same reference cautions that the March 2026 changelog did not publish numeric values for the new message types, so check the protocol definitions before hard-coding 21.

**3. Send the request on the signaling socket.** The media socket is the wrong channel for this message.

```javascript
signalingWs.send(JSON.stringify({
  msg_type: 21, // STREAM_CLOSE_REQ
  rtms_stream_id: streamId
}));
```

**4. Wait for the reply.** A `STREAM_CLOSE_RESP` should arrive, and normal connection shutdown and cleanup follow it.

**5. Look at your other signaling handlers.** In the plugin's low-level example, the signaling message handler has two cases: msg_type 2 (handshake response) connects to `msg.media_server_url`, and msg_type 12 (keep-alive request) is answered with `{ msg_type: 13, timestamp: msg.timestamp }`. Its `close` handler only logs and leaves a placeholder, because reconnection logic is left to the app:

```javascript
signalingWs.on('close', (code, reason) => {
  console.log('Signaling closed:', code, reason);
  // Implement reconnection logic
});
```